**Q: I set `CLAUDE_CODE_MCP_STARTUP_WAIT_MS` to `0` in my Claude Agent SDK app, so the first turn should never wait on MCP. Why is there still a pause?**

Zero doesn't remove every wait. The variable (Claude Code v2.1.274 or later) controls the first-turn wait for still-connecting stdio, HTTP, and SSE servers, but three waits apply whatever value it has:

- A `permissionPromptToolName` server gets up to `MCP_TIMEOUT`, which is 30 seconds by default.
- An in-process SDK server, one that runs inside your application, gets up to `MCP_TIMEOUT` per connect attempt.
- A named server that is still connecting gets at least up to 2 seconds, so values below `2000` don't shorten its wait.

A server becomes named when, for example, `mcp__github__*` appears in `allowedTools`. Naming has affected the wait since v2.1.284.